**A `Notification` hook that pings the desktop in Claude Code**

A `Notification` hook can fire a desktop notification in a terminal that reads OSC `777`, such as Ghostty or Warp. This Bash script returns the escape sequence in the `terminalSequence` field for Claude Code to emit:

```bash
#!/bin/bash
# Notification hook: ping the desktop when Claude Code needs attention.
input=$(cat)
title="Claude Code"
body=$(jq -r '.message // "Needs your attention"' <<<"$input")
seq=$(printf '\033]777;notify;%s;%s\007' "$title" "$body")
jq -nc --arg seq "$seq" '{terminalSequence: $seq}'
```

The `jq -nc --arg` call builds the JSON and escapes quotes, backslashes, and newlines in the message. Users of tmux or GNU screen must first complete the setup for those tools.